**Q: Building the error table for my handler. How many ways can a memory text replacement fail, and what are the exact messages?**

The `str_replace` command of the Claude API memory tool, which replaces `old_str` in the file at `path`, has three recommended failure strings.

Missing file:

```text
Error: The path {path} does not exist. Please provide a valid path.
```

No match:

```text
No replacement was performed, old_str `{old_str}` did not appear verbatim in {path}.
```

More than one match:

```text
No replacement was performed. Multiple occurrences of old_str `{old_str}` in lines: {line_numbers}. Please ensure it is unique
```

Only the first begins with "Error:". The third needs the line numbers of the matches, so collect them while searching. A path that is a directory should also get a "file does not exist" error.